The enablement lead at a manufacturing company emails a survey every quarter to ask whether Claude's answers are useful. Few people reply, and nobody remembers which answers were good.

Claude Desktop on 3P (third-party deployments) can collect this feedback in the app. The boolean key `rateChatsEnabled`, labeled "Rate chats" and available since version 20.10192.0, lets users rate Claude's responses in the Claude tab and sends the feedback to your collector:

```json
{
  "rateChatsEnabled": true
}
```

Each rating arrives as the event `custom3p_reply_rated` and names the user as other events do. Text that the user typed in a rating is always sent, whatever `otlpContentCapture`, the key that lists content sent unredacted, says. The administrator should also check that `otlpDesktopLogLevel` is not `off`, because users cannot rate responses at that level.